**Decision guide: choosing a type, method and scope for a Zoom webinar**

Three choices come up when working with webinars through the Zoom REST API. The values below are those listed in the REST API webinars reference of the partner-built Zoom plugin, found in the anthropics/knowledge-work-plugins GitHub repository.

**Which type value describes the webinar?** The first question is whether the webinar recurs. If it does, the second is whether it has a fixed time.

| Situation | Type value |
|---|---|
| A single webinar | 5 |
| Recurring, no fixed time (no schedule) | 6 |
| Recurring, fixed time (with a schedule) | 9 |

**Which method acts on an existing webinar?** An existing webinar is always addressed at `/webinars/{webinarId}`, and the goal determines the HTTP method. To retrieve the webinar, send `GET`. To update it, send `PATCH`. To delete it, send `DELETE`.

**Which scope is required?** A scope is a named permission, and the reference lists two of them for the webinar endpoints. An integration that views webinars needs `webinar:read`. One that creates, updates or deletes webinars needs `webinar:write`.

The last two choices line up with each other. Retrieving a webinar with `GET /webinars/{webinarId}` is a viewing operation, which corresponds to `webinar:read`. Both `PATCH /webinars/{webinarId}` and `DELETE /webinars/{webinarId}` correspond to `webinar:write`, since that scope names updating and deleting.